A solo consultant worries that code generated for a client's database will ship without anyone questioning the design or trying it out. The `vsql-extension-builder` skill in the VillageSQL Skills plugin, which builds extensions for VillageSQL (MySQL with extensions), addresses this by dividing its workflow among five specialized personas: Product Strategist, Architect, Team Lead, CTO and End-User. Each persona owns distinct phases, and strict quality gates stand between them. The plugin's marketplace listing says every extension goes through four checks before delivery. These are feasibility analysis, incremental implementation with parallel code review, a quality audit by the CTO persona, and live user acceptance testing. The consultant gets these stages by invoking `/vsql-extension-builder` with a description of the extension.